Toy manufacturers send instruction booklets to a localization service that reaches Claude through four clouds. The lead developer wants every request traced to a manufacturer and assumes that one connection procedure covers them all.

User profiles, which attribute requests to end customers, have a different first link on each platform:

- **Claude Models on Google Cloud (Google managed):** link each Google Cloud project that sends user profile IDs to the organization that creates the profiles.
- **Microsoft Foundry, deployments hosted on Anthropic:** link the organization that holds the Foundry resource, through the Anthropic account team.
- **Claude Platform on AWS:** link nothing, if the company's organization on that platform creates the profiles.
- **Claude Models on Google Cloud (Anthropic managed):** also nothing, under the same condition.

The organization that holds the profiles deserves careful choice before any linking, because a developer can't unlink an account or project without help.